**I'm new to this. What actually counts as a "Connector" in the Claude Connectors API? Only things an admin installed from the claude.ai directory?**

The term covers more than directory installs. In the Claude Connectors API (a beta for Claude Enterprise organizations), a Connector is any remote MCP server that the organization has added for its members. It can arrive in four ways:

- picked from the connector directory in claude.ai;
- entered as a custom connector by its URL;
- added when someone approves a Connector Request;
- added by Anthropic itself.

When you list them with `GET /v1/organizations/connectors`, the `created_by` field on each one tells you who added it, where that is known.